An administrator at a game studio is preparing a shared shortcut file for colleagues who use Claude Code. One colleague asks for different keys on the slider that sets the effort level, including replacements for Enter and Escape.

Part of the request is possible. The slider opens when someone runs `/effort` with no arguments, and its shortcuts live in the `EffortSlider` keybinding context. A context is the area of the app where a block of bindings applies, so changes for this slider go in a block of `~/.claude/keybindings.json` with `"context": "EffortSlider"`. The `/keybindings` command creates or opens that file.

The exception is the pair the colleague named: the slider's Enter and Escape keys can't be rebound. The administrator can offer new keys for actions such as `effortSlider:decreaseEffort` and `effortSlider:increaseEffort`, both of which require Claude Code v2.1.284 or later.